# Worked example: a warehouse assistant with sixty Claude API tools

A logistics team has written sixty user-defined tools for its Claude API assistant. Three are needed in nearly every conversation, and the rest cover rare jobs such as pallet relabelling. The team also relies on prompt caching and wants its cache entries to survive long conversations.

**Splitting the catalogue.** The 57 rare tools each receive this property:

```json
"defer_loading": true
```

A deferred tool stays out of the initial system prompt. It is loaded on demand when tool search returns a `tool_reference` for it, so the team also declares a tool search tool, `tool_search_tool_bm25_20251119`.

**Checking the cache.** Midway through a conversation, tool search surfaces the relabelling tool. The existing cache entry stays valid, because loading a deferred tool does not invalidate it.

**Placing the breakpoint.** `cache_control` sets a prompt-cache breakpoint at a tool definition. A deferred tool is not allowed to carry it, so the team adds it to one of the three tools that always load:

```json
"cache_control": { "type": "ephemeral" }
```

**Extending the setup.** Later additions follow their own rules:

- For `browser_toolset_20260801` or `computer_toolset_20260801`, `defer_loading` is set for each member inside `configs`, with the same value on every enabled member. `cache_control` goes the opposite way, on the toolset entry and never in `configs`, and it is left off when the members defer.
- For `mcp_toolset`, deferral is handled through the MCP toolset configuration.
- The wait tool, `wait_20261101`, cannot be deferred, although it does accept `cache_control`.